**Our async tool pulls in third-party text, and another tool sends payments. Anything to think about up front?**

Yes, plan for safe output handling before you build. Async tools on the Claude Messages API let your application mark a call `status: "running"` and send its output later, while Claude keeps working. Two situations call for care with that output, and you have both. The first is a tool that returns text from outside your control, like your third-party feed. The second, where it matters most, is a tool that takes a risky step, such as a payment or a deploy. Anthropic's guide "Handle async tool output safely" covers these cases, so read it before writing the loop.